The session-start scan of `.claude/skills` in Claude Managed Agents (beta) finds the skills in a mounted GitHub repository, and it runs a single time per session. It doesn't repeat, so commits pushed to the repository while the session is running are not picked up. Loading a skill that was added or edited after that point takes a new session that mounts the repository.